Someone on a florist's staff clicks Save twice on the internal settings form for the shop's order-taking agent, and the developer starts writing code to compare old and new values so that repeat clicks don't pile up duplicate revisions.

Claude Managed Agents (beta) already does that comparison. Updates have no-op detection: when a request changes nothing relative to the agent's current version, the API creates no new version and returns the existing one. In Python:

```python
saved = client.beta.agents.update(
    agent.id,
    system="You take flower orders and confirm delivery dates.",
)
print(saved.version)
```

Running this a second time with identical text prints the same number. One exception matters for the form: if the request includes `version` and that value no longer matches the current version, it returns a 409 error even when the submitted fields equal the stored ones. The form should then reread the agent and retry.